`meeting.rtms_started` and `meeting.rtms_stopped` are the webhook events that Zoom Realtime Media Streams (RTMS) uses for Zoom meetings. The payload ID for these events is `meeting_uuid`, which identifies the meeting. The app type for RTMS on meetings is a General App, as listed in the `zoom-rtms` skill of the partner-built Zoom plugin for Claude.